**Which Zoom Apps SDK events cover Collaborate mode and immersive or camera rendering?**

Each has its own event in the events reference of the partner-built Zoom plugin for Claude. For Collaborate mode, `onCollaborateChange` fires when the state of that mode changes. For rendering, the reference lists `onRenderedAppOpened` as a Layers event, and it fires when an immersive or camera rendering context has opened. The example handler treats that moment as the rendering context being ready.

```javascript
zoomSdk.addEventListener('onCollaborateChange', (event) => {
  console.log('Collaborate state:', event);
});

zoomSdk.addEventListener('onRenderedAppOpened', (event) => {
  console.log('Rendering context ready');
});
```

Both events have to be declared in the `capabilities` array of `zoomSdk.config()`, with the listeners registered after that call succeeds.